`/phone/sms_campaigns` is the Zoom Phone API path for SMS campaigns. Per the Phone reference of the partner-built Zoom plugin for Claude, a `GET` on it lists campaigns, and a `GET` with `{smsCampaignId}` appended reads one campaign. Below a campaign, the `phone_numbers` path takes a `POST` to assign a phone number and a `DELETE` with `{phoneNumberId}` to unassign one.

```
GET    /phone/sms_campaigns                                                 listAccountSMSCampaigns
GET    /phone/sms_campaigns/{smsCampaignId}                                 GetSMSCampaign
POST   /phone/sms_campaigns/{smsCampaignId}/phone_numbers                   assignCampaignPhoneNumbers
DELETE /phone/sms_campaigns/{smsCampaignId}/phone_numbers/{phoneNumberId}   unassignCampaignPhoneNumber
```